**What "Skipping connection (recent failure cached…)" means**

*Q: My plugin's tools are missing, and all Claude Code shows is the line below. What's the actual error?*

```text
Skipping connection (recent failure cached; retries automatically in 15 min, or edit the plugin config to retry now)
```

That line isn't the underlying error; it takes the place of it. Claude Code prints it when it declines to start a stdio MCP server supplied by a plugin, because a connection to that same server failed under 15 minutes ago.

To see what's really wrong, trigger a fresh attempt. In an interactive session, run `/mcp`, pick the server, and choose **Reconnect**. If that attempt also fails, Claude Code shows the error from that attempt instead of the skip message.